Five environment variables hold the federation settings for a SPIFFE workload that reaches the Claude API with a token file. The rule, organization, service account and workspace go in `ANTHROPIC_FEDERATION_RULE_ID`, `ANTHROPIC_ORGANIZATION_ID`, `ANTHROPIC_SERVICE_ACCOUNT_ID`, and `ANTHROPIC_WORKSPACE_ID`. The path where spiffe-helper saves the JWT-SVID, SPIFFE's signed identity token, for example `/var/run/secrets/anthropic.com/token`, goes in `ANTHROPIC_IDENTITY_TOKEN_FILE`. With those set, the Python SDK needs only its no-argument client constructor:

```python
import anthropic

# Reads the token file and the federation variables from the environment.
client = anthropic.Anthropic()
```